For teams that want async standups, check-ins, team updates, polls and surveys in Slack or Microsoft Teams, along with progress summaries there, the Claude marketplace carries an entry that advertises these functions. It appears under the tagline "Run standups and polls" and belongs to Geekbot. The page is found at claude.com/marketplace/plugins/geekbot, and it notes that a paid Geekbot plan is needed for the feature.